`legal-builder-hub` in Anthropic's Claude for Legal repository runs a security review on every install of a community skill. The review has three parts: a hidden-content scan, injection detection and a structural trust check. Skills are scanned again when they update, and the README says this catches a skill that was clean at v1.0 and poisoned at v1.1. The plugin also keeps an install log, an auditable record of what is installed, from where, under what license and with what review verdict.